**I want a checklist of calls where the Claude SDK won't resume a paused turn for me, so I can audit our codebase.**

Search for four patterns. Automatic resuming for Resumable Messages (beta) doesn't apply to:

1. Token counting calls.
2. Requests sent through the Message Batches API.
3. Requests where your code sets `thread` itself (`Thread` in C# and Go) without going through the thread helper.

The fourth pattern is the SDK's fallback middleware, which automatic resuming doesn't work with. That middleware returns an error for any request that enables Resumable Messages. For the third item, moving the request onto the thread helper brings it under automatic resuming, since the helper resumes turns for you.